**MCP Working Group: goal**

A Working Group (WG) in Model Context Protocol (MCP) governance exists to facilitate community collaboration on one of three things: a specific SEP (a numbered MCP proposal), a themed series of SEPs, or an officially endorsed Project. This definition comes from SEP-1302, a Standards Track proposal created on 2025-08-05. SEP-1302 has Final status and is preserved as a historical record of the accepted design, so changes made after finalization are not reflected in it, and the current specification and its changelog hold the authoritative requirements.